**Q: Say my MCP server has several tools and several interfaces. With MCP Apps, how would a host work out which interface belongs to which tool?**

Through the tool's metadata. In MCP Apps, the Model Context Protocol extension for interactive user interfaces, a server predeclares each interface as a UI resource with a `ui://` URI. Under the design in SEP-1865 (created 2025-11-21), a tool then references its `ui://` resource in its metadata. That reference associates the interface with the tool, and it is also the mechanism for resource discovery. For the exact requirements, use the current specification: SEP-1865 is preserved as a historical record of the accepted design and does not reflect later protocol changes.